Posting a message to Slack, or answering in one particular Slack thread, is something Claude can do from Claude Code when the right server is connected. Claude Code gains integrations like this from Model Context Protocol (MCP) servers, which link it to external services. For Slack messages and thread replies, the server is slack-mcp.